**A sandbox fix in project settings that doesn't take effect**

Suppose a change to Claude Code's Bash sandbox configuration is saved in a project's `.claude` settings files and nothing changes. If the organization makes Bash sandboxing mandatory, Claude Code is allowed to disregard those project files. The fix should go in `~/.claude/settings.json` instead. One exception remains: when managed settings lock the setting in question, only an admin, who edits managed settings, can alter it.